Emails that should go out only after someone says yes need a checkpoint ahead of the send. For a Go program on the Claude API that automates tool use, that checkpoint belongs at the top of the tool's handler, before any side effect happens. Placing it in the outer loop fails, since the runner executes requested tools and adds the assistant message and their results on every turn. The gate must also tolerate parallel calls, because one turn's handlers execute at the same time. The component with this behavior is the beta `BetaToolRunner`, provided by the Go SDK's `toolrunner` package.